# Worked example: fixing one failing test in a Claude Code cloud session

Dana wants a failing test repaired on a feature branch of `acme/webapp` while she works on something else. She uses a Claude Code cloud session, which runs Claude Code on a cloud VM and is available on Pro, Max, Ultra, and Team plans and for Enterprise users with a seat that includes Claude Code. GitHub is already connected and her cloud environment exists.

**Repository.** At claude.ai/code she clicks the repository selector below the input box and picks `acme/webapp`. Had the input box been in the middle of the window, she would have opened the folder menu, the first control under it, and then the **Repositories** submenu. The selector also exists in the Code tab of the Claude mobile app, and she could add more repositories to the same session.

**Branch.** The control after the repository selector holds the branch. She changes it from the default to her feature branch.

**Permission mode.** In the input box's **+** menu she selects **Permission mode**. Cloud sessions offer Auto, Accept edits, and Plan, but not Manual or Bypass permissions. She chooses Accept edits, so Claude can run most shell commands and make most file edits without asking her.

**Task.** Her first draft is "fix tests", which is too vague. She rewrites it as "Fix the failing auth test in `tests/test_auth.py`", pastes the error output, and states the behavior she expects.

She presses Enter. Claude clones the repository, runs the setup script if one is configured, and begins. This task has a session and a branch of its own, so Dana submits a second one, "Add a README with setup instructions", without waiting for the first to finish.